Call sites overlooked in a 0.x to 1.x upgrade of the `anthropic` Python SDK nearly all surface as type errors once 1.x is installed. For that reason, a project's configured type checker is a strong way to find leftover work. Verification also has a baseline requirement, which is that the upgraded files or directory compile. The command for it is the following, with the upgraded path in place of `<scope>`, and it has to pass:

```bash
python -m compileall -q <scope>
```